If a 400 error appears right after pointing a Messages API client at `claude-fable-5-2`, check whether the request tries to switch reasoning off or limit it to a token count. Claude Fable 5.2 rejects this setting:

```json
{"thinking": {"type": "disabled"}}
```

It also rejects `{"type": "enabled"}` sent with `budget_tokens`. Delete the `thinking` field, or change it to `{"type": "adaptive"}`, and tune depth through effort. The mode that Claude Fable 5.2 always runs in is adaptive thinking.